Vaults and vault credentials in Claude Managed Agents (beta) should not be archived or deleted from a `limited` sandbox as a way of replacing them. Should the archive or delete call succeed, the old vault credential is unusable from then on. That stays true even if the follow-up call to save a replacement fails. Calls that save vault credentials belong on your own machine, CI or servers.